**Where's the field showing how much the member asked for? I want to approve their spend increase at the number they requested.**

There is no such field. A spend limit increase request in the Spend Limits API (Claude Enterprise only) carries no requested amount, so choosing the new limit is up to the admin. You send it as `amount` when calling `POST /v1/organizations/spend_limit_increase_requests/{id}/approve`, as a string in minor units such as cents for USD.

Approving a pending request does two things: it writes a per-user spend limit for the requester at that amount, and it moves the request to `approved`. Setting a limit directly through `POST /v1/organizations/spend_limits` does not transition a pending request, so use the approve endpoint to resolve it. You need an Enterprise Admin API key with `write:spend_limits`.